Linked Google Cloud projects or AWS accounts are an extra requirement for vendors that offer zero data retention (ZDR) to their customers through applications to Anthropic. Projects apply on Claude Models on Google Cloud (Google managed), and accounts apply on Amazon Bedrock. A vendor can't unlink them itself. Microsoft Foundry works differently: the vendor asks its account team to link the Foundry organization.